`failed` is a status that an application puts on a `tool_result` block to close an async tool call, which on the Claude Messages API is a call first answered as `running`. Its only effect is on the conversation: Claude learns that the call has ended. The test run, build or remote job behind the call is untouched and carries on. Since the application started that work and runs it, the application's own code has to stop it as a separate step.